**Code review: two flawed ways to report a missing room**

A pull request for a room-booking MCP server, written with version 2 of the MCP Python SDK, handles an unknown room ID in its `book_room` tool. The standard for this review comes from the shape of an MCP tool result. Each result has a field named `isError`, which is true when the tool failed. A failed result needs that field set to true, and it also needs an error message.

*First attempt*

```python
if response.status_code == 404:
    return {"error": f"No room has the ID {room_id}."}
```

The check is fine, but returning the error is not. Claude receives the text, while `isError` is not set to true. The failure therefore looks like a successful answer.

*Second attempt*

```python
if response.status_code == 404:
    raise ValueError(f"No room has the ID {room_id}.")
```

This version has the opposite gap. An ordinary Python exception such as `ValueError` does set `isError` to true, but the message inside it is not sent. Claude can tell that the call failed and has to guess why.

*Requested change*

```python
from mcp.server.mcpserver.exceptions import ToolError

if response.status_code == 404:
    raise ToolError(
        f"No room has the ID {room_id}. "
        "Call find_available_rooms to look up the room's ID."
    )
```

Of the three versions, only `raise ToolError(...)` meets both requirements: the message reaches Claude and `isError` is true. The line also stops the function at that point.

Apply the same pattern to the rest of the tool. Each problem it can hit needs a pair: a check that detects the problem, such as the `if` statement here, and a `raise ToolError(...)` with the message in the parentheses.